**Q: Upgrading our web service to `anthropic` Python SDK 1.x. I see two ways to handle the `httpx` change: edit imports or alias globally. How do I pick?**

Look at how entangled your `httpx` use is. SDK 1.x runs on `httpx2`, a fork of `httpx`, and `httpx2.alias_httpx()` redirects `import httpx` and `import httpcore` to the fork across the process. That call is the better choice than per-module edits when your code is an application and either of these holds:

- It shares clients, transports or exception types between the SDK and other `httpx` code.
- It relies on tooling that patches `httpx` itself, such as tracing or APM instrumentation or HTTP mocking.

Otherwise, editing imports works: a module that uses `httpx` only for the SDK can write `import httpx2 as httpx`. A library always takes the import-editing route.